According to its Claude marketplace listing, the Adspirer Advertising Agent plugin tracks five advertising metrics. They are ROAS (return on ad spend), ACoS (advertising cost of sales), CPA (cost per acquisition), CTR (click-through rate) and cost per lead. The plugin runs ad campaigns from Claude through Adspirer's hosted MCP (Model Context Protocol) server, and metric tracking is one of the capabilities it lists.